Cloud KMS keys and Cloud Storage buckets configured for Enterprise Frontier Safeguards (EFS, in beta on Google Cloud's Agent Platform) still have a job after their setting ends. Whether the customer replaces the setting, removes it or turns it off, the old key or bucket must go on working in Google Cloud, and the access that the customer granted must stay as it was. Anthropic still needs that key or bucket for the data already stored. Retrieving the project's data controls shows how long to keep it.